**Q: I assumed the below-level worksheet in the `k12-lesson-differentiation` skill would restate each task in simpler words. Isn't that how it works?**

A: No. The skill requires every tier document in `differentiation.json` to pull task text with `from_shared` blocks, which insert content registered once in the file's `shared` block. Task text is never re-typed, reworded or split into a document's own blocks. A tier pulls a task like this:

```json
{"type": "from_shared", "key": "t1", "label": "1"}
```

The aim is that the teacher plan and all three tier documents stay verbatim-consistent. The skill's stated reason is that reworded tasks drift apart in revision. Support for the Below tier comes through scaffold blocks placed before the task, while the task wording itself stays the same everywhere.